**Q: Some files in my Compliance API export script crash it because the type and size come back empty. I thought every file had a MIME type. What's going on?**

Both fields are nullable in the response of the Claude Compliance API's Get file metadata endpoint (`GET /v1/compliance/apps/chats/files/{claude_file_id}`).

`mime_type` is the MIME type of the file's preferred downloadable variant, for example `application/pdf`. It may be null for files that have no downloadable content, such as code-interpreter outputs. `size_bytes` is the size in bytes of that same preferred downloadable variant, and it is null when the size is not known.

A PDF with both values populated looks like this:

```json
"mime_type": "application/pdf",
"size_bytes": 1048576
```

Have the script check each field for null before using it.